"When do you bring in outside counsel for a second opinion" is the question meant for solo lawyers and small firms with no hierarchy, in place of "who approves above your authority." Their practice profile gets an `**Escalation:**` line under `## Company profile` built on consultation triggers (outside counsel firm, named senior colleague) rather than approval levels. One question survives for these users: the M&A module still asks about the "deal lead." These instructions to Claude come from the cold-start interview skill of Anthropic's corporate-legal plugin in anthropics/claude-for-legal.